**I already skip error results inside my message loop. Why did my script still crash when the agent couldn't match the schema?**

A single-shot `query()` call in the Claude Agent SDK does two things on failure. It yields the error result, for example `error_max_structured_output_retries` when output can't be validated against your schema within the retry limit, and afterward it throws in TypeScript or raises in Python. A check inside the loop handles only the message. Wrap the whole loop in `try`/`catch` (TypeScript) or `try`/`except` (Python). In TypeScript, with `schema` as your JSON Schema:

```typescript
try {
  for await (const message of query({
    prompt: "Research Anthropic and provide key company information",
    options: { outputFormat: { type: "json_schema", schema: schema } }
  })) {
    // handle each message here
  }
} catch (error) {
  console.error(`Session ended with an error: ${error}`);
}
```